**I want a poster for a video game. I assume the canvas-design skill loosens up and goes cartoony for that kind of request?**

It is written to do the opposite. Anthropic's canvas-design skill flags as important that the approach should stay sophisticated for any type of content, and it names movies, games and books as cases where this still holds. Claude is told never to lose sight of the idea that the output should be art, "not something that's cartoony or amateur." A request for a game poster is therefore held to the same standard as any other piece made with the skill.